**The Linear workflow description in Anthropic's skills guide**

Among the good skill descriptions in Anthropic's "The Complete Guide to Building Skills for Claude" is one for Linear, marked "includes trigger phrases". Trigger phrases are the words a user might say that signal a skill should be used. The sample opens with the project workflows the skill manages, namely sprint planning, task creation and status tracking, and closes with the trigger clause:

```yaml
description: Manages Linear project workflows including sprint planning, task creation, and status tracking. Use when user mentions "sprint", "Linear tasks", "project planning", or asks to "create tickets".
```